**Q: I keep my Claude Code skill descriptions under 250 characters because anything longer gets cut off in the listing. Is that still the limit?**

That figure is outdated. Claude Code 2.1.105 (April 13, 2026) raised the listing cap for skill descriptions from 250 to 1,536 characters, so a description well beyond 250 characters could be listed in full.

A cap still existed, and longer descriptions could still be truncated. To make that visible, the same release added a startup warning that appears when skill descriptions are truncated. If you see that warning when Claude Code starts, shorten the description so it fits within the cap.